Dmitri, a backend developer, registered his team's Claude Code plugin catalog pinned to the `main` branch, and it was refused. The repository is on his company's approved list, so he suspects a bug.

The behavior follows the matching rules of `strictKnownMarketplaces`, the managed allowlist of plugin marketplace sources. For `github` and `git` entries, the `repo` or `url`, the `ref`, and the `path` must all match, or be absent on both sides. His administrator's entry has no `ref`, so it doesn't cover a source with `ref: "main"`. An entry that names the ref does:

```json
{
  "strictKnownMarketplaces": [
    { "source": "github", "repo": "your-org/approved-plugins", "ref": "main" }
  ]
}
```

Entries of the `url` type work differently. Claude Code matches them on the `url` value alone and doesn't compare `headers`.